To find out who is in a particular RBAC Group, send the Claude API a `GET` request on that group's `members` path, with the group's ID in place of `{rbac_group_id}`:

```
GET /v1/organizations/rbac_groups/{rbac_group_id}/members
```

The method matters, because a `POST` to the same path adds a User to the group instead. The `GET` operation is in beta and is named List RBAC Group Members.